A physiotherapist who runs a small practice has wanted a simple booking and follow-up tool for years. She never learned to program and has always assumed this rules her out of making one herself.

Jun Tsuji's Code with Claude session on the democratization of software development speaks to that assumption. According to the session's description, the barrier to building software has fallen, and the real constraint has moved. The old limiting question was "can you code?" The description says the question is now "can you put the problem into words?"

If that claim holds, her missing programming background is no longer the main obstacle. The skill that counts is describing clearly what she needs: who books, what happens after a visit, and where the current process breaks down.